How much house can an electrician and his partner afford, and what would the payment be each month? They have a rough savings figure and two incomes, but interest rates have moved since they last checked, and an old rate would give them the wrong number. The Zillow plugin for Claude, listed in the Claude marketplace, addresses this: its listing says it can calculate home affordability and monthly mortgage payments using live rates from Zillow Home Loans. The plugin's tool list includes two tools named for these calculations, `calculateHomeAffordability` and `interestRateMortgagePaymentSimulator`. Because the rates are live, according to Zillow's listing, the figures reflect current Zillow Home Loans rates.